**Questions and answers: was anything stored after a Claude Tag API error?**

*A request to set a Slack channel up came back with `slack_channel_set_up_settings_refused`. Is the channel set up?*

Yes. The beta Claude Tag API returns this code with HTTP 400 when the request succeeded in setting the channel up and its `settings`, the Claude Tag settings for that channel, was refused after that. The channel stays set up, and every setting on it is unset.

*How does `slack_channel_set_up_settings_conflict` differ?*

It uses HTTP 409, and the cause lies outside the request. The request set the channel up, and then something else either changed the channel or removed it. Nothing from `settings` was stored. Because removal is one of the two possible causes, this error does not promise that the channel is still set up, whereas the 400 error does.

*Do these two errors say which channel was involved?*

Both have a `slack_channel_id` field in their details. It holds the identifier of the channel that the request set up, which starts with `slch_`.

*What does `compliance_configuration_restricted` mean?*

This code comes with HTTP 403. It reports that the organization's compliance configuration does not let Claude Tag store anything new. The two set-up errors describe what happened to one channel during one request, while this one describes a restriction that comes from the organization's configuration.